# How to build an affinity map with the synthesize-research skill

The synthesize-research skill, part of Anthropic's product-management plugin in the GitHub repository anthropics/knowledge-work-plugins, describes affinity mapping as a collaborative method for grouping research observations. The method has five steps.

1. **Capture observations.** Write every distinct observation, quote or data point on its own note. A note carries one observation only, so two insights mean two notes.
2. **Cluster.** Put related notes together by similarity. Do not decide on categories in advance; the skill wants them to emerge from the data.
3. **Label clusters.** Give each cluster a descriptive name that captures the thread its notes share.
4. **Organize clusters.** If patterns emerge among the clusters, arrange them into higher-level groups.
5. **Identify themes.** Read the key themes off the clusters and the relationships between them.

While working, move notes from cluster to cluster freely, since the skill holds that the first grouping is rarely the best. A cluster that grows too large probably holds several themes and should be split. A note that fits nowhere is an outlier, which the skill calls interesting, and it need not be forced into any cluster. The skill also says the act of grouping is as valuable as the finished map, because it builds shared understanding.

For open-ended survey responses, meaning free-text answers, the skill gives a related routine for reaching themes. It treats each response like a mini interview note: code the response with themes, count how often each theme appears across responses, and pull representative quotes for every theme. Any theme that shows up in those answers but not in the structured questions is something the researcher did not think to ask about.